After giving a fitness app's chart-reading agent a stronger model to call on, a developer sees no improvement in answers about training-load graphs. The first thing to count is how often the help is actually requested.

On Claude Managed Agents, an advisor is a second model that the executor, the model doing the task, can consult. Configuring one does not mean that the executor will use it. On the Chartography benchmark, measured on September 20, 2026, Claude Opus 5.5 at `low` effort consulted its Claude Fable 5.1 advisor on only 1 of 300 tasks. It scored 59, 63 and 63 with the advisor configured, against 70, 68 and 68 alone. Those runs had server-side fallback off and a safety classifier judging every tool call, and spreads between runs on this benchmark reached up to 10 points. The developer should measure the consult rate and compare results with the advisor removed.